**How do I stop users from adding their own `sshHostCommands` entries?**

*Only the create-machine commands that IT deploys should be usable in Claude Desktop.*

Use the `strictPluginOnlyCustomization` settings key. With `"hooks"` in it, your deployed `sshHostCommands` entries are allowed and the ones users wrote themselves are turned off:

```json
{
  "strictPluginOnlyCustomization": ["hooks"]
}
```

If the key is already in your settings, append `"hooks"` to the existing array. Check one side effect before rolling it out: depending on your other managed sources, the same value can also stop Claude Code hooks defined in user, project, and local settings, so people who rely on such hooks may lose them.